Priya, an event planner whose company has a Claude Team plan, wants Claude Cowork to compare venue prices across a dozen websites. She would rather not add anything to her laptop's browser, and she doesn't want to wait for IT to push out an add-on.

The Cowork built-in browser suits her. It is Claude's own browser, and it opens in the Claude side panel inside the Cowork desktop app. Nothing has to be installed for it, unlike Claude in Chrome, which depends on an extension in the user's Chrome browser.

One condition matters for her plan: the built-in browser needs the desktop app to be open and online. Her organization must also have the Built-in browser setting turned on.